Automation that replays a saved repository list can give Claude access that nobody intended. The cause is a stale name: a repository was renamed on GitHub, another one took over the name it left, and the saved list still carries that name. The guard in the Claude Tag API (beta, Claude Enterprise organizations only) is ordering. Before updating a Claude Tag Bundle from a stored list, correct the list's names from a fresh read of the Bundle's repositories.